Claude Code Analytics falls outside Zero Data Retention (ZDR) on Claude for Enterprise and follows standard data retention policies. It does not store prompts or model responses. It does collect productivity metadata, such as account emails and usage statistics. For ZDR organizations, contribution metrics are not available, and the analytics dashboard shows usage metrics only.